**Q: First morning running morning-plant-pulse, so there's no history. What does the Trend panel show? And what if the skill has to fall back?**

With no stored history and nothing to back-fill, the Trend panel of the Operations Command Center in Claude for Manufacturing holds no empty chart. It says: *"First run: no stored history yet. The trend starts with tomorrow's run."*

A fallback run is different, because the trend cannot read stored records then. If the exports themselves cover earlier days, the panel may be built from them during that run and labelled *"from this run's exports, not stored history"*. If they don't, the panel states that the trend is unavailable because the dashboard could not be read.